Three AlphaFold2 (AF2) confidence values and one structural comparison appear among the cut-offs of a 2025 binder design method: pLDDT above 0.8, i_pTM above 0.5, normalised i_pAE under 0.35, and a root-mean-square deviation under 3.5 Å between the bound and unbound binder. The thresholds reference of the binder-gauntlet skill lists these figures and asks that the three AF2 values be checked against the tool's `default_filters.json` file before anyone quotes them. The method is BindCraft, from Pacesa et al. in Nature.